**Q: While a Claude batch runs, I'd love a log line showing how much is left, plus a quick tally at the end. Do I have to go through every result to get that?**

No. A batch object retrieved from the Message Batches API has `request_counts`, with fields such as `processing`, `succeeded` and `errored`. In the Python SDK, print `processing` as you poll and the other two after the batch ends:

```python
import time

while True:
    batch = client.messages.batches.retrieve(message_batch.id)
    if batch.processing_status == "ended":
        break
    print(f"processing: {batch.request_counts.processing}")
    time.sleep(60)

print(f"Succeeded: {batch.request_counts.succeeded}")
print(f"Errored: {batch.request_counts.errored}")
```

`client` is an `anthropic.Anthropic()` instance and `message_batch` is the created batch. To find out which requests errored, iterate the results and check each `custom_id`.